**Q: Can I get OpenTelemetry traces for Claude API calls from Python, including what happens on Anthropic's side?**

You can get both halves in one trace. An October 2026 Claude Cookbook recipe, "Trace Claude API requests and Managed Agents sessions with OpenTelemetry," shows that the Anthropic Python SDK emits OpenTelemetry spans for four things: Messages API requests, streams, tool-runner loops and Claude Managed Agents sessions. A span is one recorded unit of work within a trace, and the recipe reads these spans attribute by attribute. It then exports them to a backend that accepts OTLP, the OpenTelemetry protocol. For the server side, you add a Console destination, which makes the Claude API's server-side spans join the same trace as the spans from your SDK code.